**Test plan: proving that each code path delivers the Claude user profile ID**

**Purpose.** An end customer's requests should reach the Claude API with the `uprof_` ID of their user profile, the record that attributes traffic to them. Passing functional tests can't show this. The response never repeats the ID, so a call succeeds even when a forgotten code path omits it or a proxy or gateway strips the `anthropic-user-profile-id` header.

**Behavior the test relies on.** A malformed or unrecognized ID is rejected with a `400`. A request with no ID is not attributed to any end customer. The exception is a workspace with a user profile attached, which rejects requests that carry a different ID or none.

**Procedure.** For every path, send the same request twice:

1. First with a malformed ID, such as `not-a-profile`.
2. Then with a real ID.

| Malformed ID | Real ID | Verdict |
| --- | --- | --- |
| `400` | Succeeds | The API reads the ID on this path. |
| Succeeds | Any result | The API doesn't read the ID on this path. |

**Test data.** Use fresh conversations. Switching to or from the ID of a `passthrough` profile (a company that buys API access from you) partway through a conversation can cost it its earlier thinking blocks.

**Paths with different rules**

- On Amazon Bedrock, the ID belongs in the request body, so a header is the wrong thing to inspect.
- Claude Managed Agents sessions ignore user profile IDs, so they provide no attribution to test.

**Ongoing signal.** Log the ID with each request and count the end-customer requests that left without one. Such logs record what you sent, not what arrived.